**Switching modes won't rescue an impossible continuation**

Some refused Claude requests can't be continued, so a retry can't pick up from the partial output on another model. A developer who appends that output anyway receives a 400 error, and changing the fallback credit (beta) redemption mode from `strict` to `best_effort` doesn't alter the result. Since the request fails in either mode, no outcome reason is reported for it. The reason name that corresponds to the case, `continuation_excluded`, is not returned and needs no branch in retry logic.